Alice and Bob each chat with a Ruby application built on Claude, and the provider has no server-side refusal fallback, so the SDK retries refused requests through the beta `Anthropic::BetaRefusalFallbackMiddleware`. How many state objects are needed? Two, since the scope is the conversation. All of Alice's `client.beta.messages` calls reuse hers and all of Bob's reuse his. The class that provides them is `Anthropic::BetaFallbackState`.

```ruby
alice_state = Anthropic::BetaFallbackState.new
bob_state = Anthropic::BetaFallbackState.new

client.beta.messages.create(
  model: model_id,
  max_tokens: 16000,
  messages: alice_messages,
  request_options: {fallback_state: alice_state}
)
```